A platform engineer opens a model's security report and finds warnings that an attacker could control the configuration. In her environment the config is trusted, so the warnings are noise.

Anthropic's guide "Using LLMs to secure source code" (May 27, 2026), which covers working with Claude Opus, names the most common cause of such false positives: the model lacks a good understanding of the team's trust boundaries, the lines between trusted and untrusted inputs. It might assume a client could send corrupted values, or that an attacker could control the config, when those inputs are trusted.

The error also runs the other way. A model might assume an internet-facing service is internal-only and under-report true vulnerabilities. In both cases, Anthropic says, "the model is wrong about the threat model, not the code." The guide's remedy is to build a threat model before scanning and name what is trusted in it.